**Levels 1, 2 and 3 of Claude Cowork Adoption Compared**

The three middle rungs of Anthropic's Claude Cowork maturity model, set out in the guide "Deploying Claude across your organization", all involve Claude doing work with a team's own material. They differ in how repeatable the work is and in what sets it running.

| Level | What the user does | The guide's example |
|---|---|---|
| 1 | Builds something new | "Here's the deal folder. Draft an investment memo." |
| 2 | Turns a task into a skill | A /variance-analysis skill |
| 3 | Bundles, builds and schedules skills | A 7:30am morning briefing |

At Level 1, Claude reads the user's files and connects to their tools to create an output such as a spreadsheet, a diagram, a deck or an email. The example is a direct request that points Claude at a folder.

Level 2 adds consistency. A skill, as the model describes it, is one markdown file that runs the same task the same way every time. The illustrative /variance-analysis skill knows the team's tables, its thresholds and the format that the CFO prefers.

Level 3 adds combination and scheduling. Users bundle skills, build their own, and schedule them to run on their own, so that a skill returns analysis or carries out a daily workflow. In the guide's illustration, a morning briefing fires at 7:30am and gathers calendar, pipeline and overnight Slack onto a single page.